"Control plane" is the term shared by the descriptions of Snowflake and Databricks, two of Anthropic's partners for OpenTelemetry tracing of Claude requests. Snowflake is an agentic control plane with built-in observability and governance. Databricks is a unified AI control plane for observability and evaluation. Either one can receive traces, meaning complete records of individual requests, from the Claude API and the Anthropic SDK through the OpenTelemetry Protocol (OTLP).